**Signed callbacks with a capped lifetime: webhook mode in MCP Events**

Events can reach a subscriber as HMAC-signed POST requests to its callback URL in place of being written to a stream. This is webhook mode in SEP-3415, the Model Context Protocol (MCP) Events Extension (2026-10-05). Its non-normative SDK guidance reuses the two push patterns, poll-driven and direct emit, to produce the events. Subscriptions last for a granted TTL, and the server limits how long a grant can be: with a 30-minute cap, a client suggesting more receives no more than 30 minutes. The Python example configures the cap through `webhook_ttl`.

```python
server = MCPServer(
    webhook_ttl=timedelta(minutes=30),  # cap on granted TTL; client suggestions are clamped to at most this
)
```